**Delete Bundle Credential (Claude Tag)**

Delete Bundle Credential is an endpoint of the Claude Tag beta organization API. It deletes a credential from a Bundle, together with the access to hosts that the credential gave.

```
DELETE /v1/organizations/claude_tag/bundles/{bundle_id}/credentials/{credential_id}
```

Claude Tag stops sending the credential within about a minute. The deletion cannot be undone, and it does not revoke the secret at the service.